Henrik, a retired bus driver, is trying out the Versine plugin, which lets Claude send, request and split money with friends. He is cautious by habit and wants to decide for himself how much Claude is allowed to do, instead of accepting everything at once.

The place to make that choice is the Versine app. Versine's listing on the Claude marketplace says that the user chooses what Claude may do, through fine-grained permissions that are set from the app's settings. Henrik therefore opens the settings in the Versine app and picks the permissions there. The plugin's tools also include one named `get_permissions`. The listing describes a further safeguard as well: no money leaves the account until he reviews the payment and approves it with his passkey in the Versine app.